**Q: Does the Cyber Verification Program work on Amazon Bedrock?**

It does, with a condition. All three tiers of Anthropic's Cyber Verification Program (CVP), namely Defense Access, Red Team Access, and Specialized Access, are available on Amazon Bedrock. Access there requires a data retention exemption that covers CVP, so an organization without such an exemption can't use the program on Bedrock. Don't confuse this with Claude Platform on AWS, which is a different way to access Claude. On Claude Platform on AWS, all tiers are also available, and the step to take is linking your account before you apply.